**Do MCP Maintainers get merge access to everything?**

No, their merge privileges cover the areas they own. The Model Context Protocol (MCP) Contributor Ladder, set out in SEP-2148 (created 2026-01-15), describes Maintainers as trusted stewards who carry operational responsibility for specific areas, and merge rights follow that scope. The role brings four other privileges. A Maintainer can sponsor new Maintainers, takes part in roadmap and prioritization discussions, participates in releases, and is listed in the project's `MAINTAINERS.md` file.